**What to check after setup in an MCP tunnel CA replacement (Claude Enterprise)**

*Setup finished after I deleted the setup-created CA. Can an Owner revoke the old one now?*

Not yet. First confirm that the stored certificate authority (CA) signed the stored server certificate. On Docker Compose, run this in the deployment directory:

```bash
sudo openssl verify -no-CApath -no-CAstore -CAfile data/ca.crt data/tls.crt
```

On Helm, the check runs `openssl verify` against the `ca.crt` and `tls.crt` values read from the `mcp-tunnel` Secret.

Proceed only when the output shows `OK`. With any other result, revoke nothing. Even after `OK`, revocation waits: you serve the new certificate, confirm that the CA fingerprint changed, and test the tunnel with a tool call before the old CA is revoked.